`claude mcp add --web` is a command added in Claude Code 2.1.335. It takes a remote MCP server and adds it as a claude.ai connector, and it does this from the terminal where Claude Code, Anthropic's agentic coding tool, runs. The command has one stated condition: it is available on paid plans.

```bash
claude mcp add --web
```